`aws_access_key` and `aws_secret_key` are the Python options that give the beta Claude Platform on AWS client an explicit AWS key pair, which it uses for SigV4 request signing. The other SDKs name the pair as follows.

| SDK | Access key | Secret key |
| --- | --- | --- |
| Ruby | `aws_access_key` | `aws_secret_access_key` |
| TypeScript, PHP | `awsAccessKey` | `awsSecretAccessKey` |
| Go | `AWSAccessKey` | `AWSSecretAccessKey` |
| Java | `.awsAccessKey()` | `.awsSecretAccessKey()` |
| C# | `AwsClientOptions.AwsAccessKey` | `AwsClientOptions.AwsSecretAccessKey` |
| Rust | `Auth::provider()` | `aws_credential_types::Credentials` |